An action, a thing to create, and key constraints can all fit in a single opening line to Claude. Suppose the action is to generate, the output is a meal plan, and the constraints are one day, an athlete, and dietary restrictions that must be met. Claude Academy's clear and direct example states all of this immediately: "Generate a one-day meal plan for an athlete that meets their dietary restrictions."